To nominate a contributor for Member status in the Model Context Protocol (MCP) project, the nomination needs sponsors drawn from at least two different organizations, listed by GitHub handle along with the nominee. It links to the nominee's merged pull requests, the issues they filed or triaged, and the discussions they joined, and it states how many months they have participated. Sponsors then confirm that the nominee shows community values and sustained engagement. These items make up the Member Nomination Checklist in SEP-2148, the MCP Contributor Ladder created 2026-01-15.